# What Claude Code remembers, and for how long

Claude Code holds information at three levels, and each level has a different lifetime.

The longest-lived level is project memory. `CLAUDE.md` is a markdown file that can sit in the project root, the home directory or a subfolder, and Claude reads it automatically whenever a session starts. It records the project's conventions, commands and constraints so that nobody has to type them again. Running `/init` has Claude explore the codebase and generate a starter version, and `/memory` views or edits the `CLAUDE.md` files that are in scope.

The middle level is the session, meaning a single run of `claude` in a directory from launch to exit. Conversation history belongs to one session only, whereas `CLAUDE.md` carries over from each session to the next. The command `/exit` (alias `/quit`) quits the CLI, and `/resume` (alias `/continue`) reopens an earlier session so that work can pick up where it stopped.

The third level is the context window, the total text that the model can hold in mind at once. Prompts, Claude's replies and any files it has read all count toward it. Once the window fills, older content is compacted or dropped. You manage it with `/clear` and `/compact`, and `/context` visualizes what is loaded and where the space is going.

Models measure text in tokens, and one token is roughly ¾ of a word. Usage limits and API billing are both counted in tokens. Two commands report on consumption: `/cost` covers token usage and spend for the current session, and `/usage` covers your plan's usage limits and current rate-limit status. A few Claude Code commands vary by platform and plan.